**Oops, I was too generous and gave my Claude Managed Agents session a $40 limit. It's already running. Can I tighten it to $25?**

Yes, provided the session has used less than $25.00 of list cost so far. A cap moves in either direction, and the condition is the same both ways: the new `max_list_cost` must be greater than the list cost already consumed. Send this body to `POST https://api.anthropic.com/v1/sessions/$SESSION_ID` with the `managed-agents-2026-04-01` beta header:

```json
{ "budget": { "type": "limit", "max_list_cost": { "amount": "2500", "currency": "USD" } } }
```

The amount is in cents, so `"2500"` is $25.00. If the run had already consumed $30.00 at list prices, $25.00 would not qualify, and you would need to pick a value above $30.00.